Blocks of type `text` hold Claude's explanation in a Claude API response that uses the code execution tool, the server-side tool for running code in a sandboxed container. Blocks of type `server_tool_use` show what Claude is doing. Blocks of type `text_editor_code_execution_tool_result` hold the results of file operations, such as creating, viewing or editing a file. All three are interleaved in the response.